The lesson reflection for "The 4D Framework", in Claude Academy's AI Fluency for Creative Work course, has learners compare the Two Nested Loops within a collaboration of their own. They consider which loop runs more deliberately and which mostly runs on instinct. The two candidates are the inner loop, made of Description and Discernment, and the outer loop, made of Delegation and Diligence.